**Q: I'm new to embedding Zoom meetings in an Android app. What's the overall order of operations, from launch to hang-up?**

The partner-built Zoom plugin for Claude, in Anthropic's knowledge-work-plugins repository on GitHub, includes an Android Lifecycle Workflow guide for the Zoom Meeting SDK. Its core sequence has six steps:

1. The app boots and runs a permissions precheck.
2. The SDK is initialized.
3. The app authenticates for SDK access.
4. The app sends a request to join or start a meeting.
5. The app handles in-meeting events.
6. The app leaves or ends the meeting, then releases and cleans up.

Three setup steps therefore come before any join or start request, and the sequence is only finished once release and cleanup are done.